**Naming a particular file in a Claude Code prompt**

When a request concerns one known file, such as `src/auth/login.ts`, the developer can direct Claude Code straight to it from within the prompt. This is done by writing the file's path with a prefix:

```
Fix the login bug in @src/auth/login.ts
```

Doing so is quicker and spends fewer tokens than leaving Claude to search. The prefix is the at sign, which gives the pattern `@path/to/file`.